"Recently released" is the closing section of the report generated by `/legal-hold --status` in the litigation-legal plugin of Anthropic's claude-for-legal repository. It shows the last 5 released legal holds together with their dates, and it follows the "Active holds" table and the "Attention" list.

```markdown
## Recently released

[last 5 released holds with dates]
```